# The shape of the Claude Tag API: channels and workspaces

Administrators manage Claude in Slack programmatically through the Claude Tag API, a beta feature for organizations on a Claude Enterprise plan. For channel management it exposes two resources, Slack channels and Slack workspaces, and all of their paths hang from one prefix: `https://api.anthropic.com/v1/organizations/claude_tag`.

Five endpoints act on channels. `GET /slack_channels` lists a workspace's channels or finds a single one, and `POST /slack_channels` sets a channel up. With a channel's `id` in the path, `GET /slack_channels/{id}` reads its settings, `POST /slack_channels/{id}` changes them, and `DELETE /slack_channels/{id}` removes the channel, an action that can't be reversed.

Three endpoints act on workspaces. `GET /slack_workspaces` lists your workspaces, `GET /slack_workspaces/{id}` reads one workspace's settings, and `POST /slack_workspaces/{id}` changes them. A change at this level reaches further than a channel change, because channels inherit their workspace's settings.

The two resources share almost the same settings. A channel accepts `enabled`, `instructions`, `model`, `environment_id`, `guest_policy` and `reply_mode`. A workspace accepts all of these apart from `reply_mode`, the setting that decides when Claude replies.

Access follows the HTTP method. An API key carries scopes, which are named permissions: `GET` requests need `read:claude_tag`, while `POST` and `DELETE` requests need `write:claude_tag`. A request whose key lacks the matching scope fails with the error code `api_key_scope_missing`, and the remedy is a key that has it. Only the organization's primary owner can create the key, in **Organization settings > API**. Limit who holds a key with `write:claude_tag`, since that scope can also change credentials and network access and delete a channel's data.